**First run of a new reporting job**

Noor, a contractor, has just written a job that loads a client's Claude API usage and costs into a reporting database for trend charts. Her plan was to run it over a full year straight away and debug from there. For an integration with Anthropic's Usage & Cost Admin API, the advice is to test with small date ranges first and to consider the data retention needs of the use case. Noor starts with a single day of `usage_report/messages`, checks the fields, and then widens the range. She also settles with the client how much history the charts need and how long the loaded data should be kept.

```python
from datetime import datetime, time, timedelta

end_time = datetime.combine(datetime.utcnow(), time.min)
params = {
    "starting_at": (end_time - timedelta(days=1)).strftime("%Y-%m-%dT%H:%M:%SZ"),
    "ending_at": end_time.strftime("%Y-%m-%dT%H:%M:%SZ"),
    "bucket_width": "1d",
    "limit": 1,
}
```